# How to Fetch, Fill and Sign a Web Form with PDF Tools

These steps take a waiver published at a web address to a signed local file using PDF Tools, the Claude marketplace package for local PDF work in Claude Desktop.

1. **Download the form.** Give Claude the HTTP(S) URL. PDF Tools fetches the PDF to your own machine, and this covers cases where Claude's WebFetch is blocked. The download can open immediately in the viewer, ready for filling, signing, page management, extraction or analysis.

2. **Fill the fields.** Any fillable PDF is supported, including waivers, W-9s, 1099s and rental applications. If you complete similar forms often, store your personal or business details as a profile, which is a reusable set of saved details. The tool `save_profile` stores one, `list_profiles` and `load_profile` find and retrieve it, and `fill_with_profile` applies it to a form.

3. **Switch to Sign mode.** This viewer mode detects zones for signatures, initials, printed names and dates, and gives them visible coordinates that Claude can reason from.

4. **Place the signature.** Draw a new signature or reuse one saved locally. Signatures, dates and other text can go on a detected zone or on a custom one.

5. **Add any zone the detector missed.** When automatic detection is not enough, inspect the region, preview it and turn it into a typed signing zone.

Edits stay local throughout. PDF Tools tracks the active document and has automatic backup behavior for same-file mutations, meaning changes written to the same file. Page organization is handled differently: organized output is saved as a new file, so the original stays intact.